**I issued the proxy's server certificate for our Claude Enterprise MCP tunnel. The stack renews it when it gets close to expiring, I assume?**

That assumption is wrong for this option. With "your own server certificate," whoever issues the certificate also maintains it, so you check it and renew it yourself. The tunnel stack's setup component issues and renews server certificates only under the setup token and "your own CA" options. The rest of your arrangement works like this: you create the certificate authority (CA), an Owner adds it in claude.ai, and the CA key stays in your own certificate system and out of the deployment. Plan for replacing the CA in time as well.